**A one-line aside versus a longer explanation**

Imagine Claude Sonnet 5.5 debugging with tools through the Claude API. Before one call it makes a quick comment, and before another it spends a paragraph explaining what it found. The quick comment comes back as `text`. The paragraph, being longer than a sentence or two, comes back in a `thinking` block, which makes it a progress update (a beta feature). Claude Sonnet 5.6 and Claude Opus 5.6 draw the line at the same length.